**How Claude knows when to use a skill**

Claude needs a way to tell when a skill applies without having the entire skill in its context. Anthropic's guide to building skills for Claude describes a small part of each skill that stays in the system prompt at all times and carries only enough information for that decision. That part is the YAML frontmatter of `SKILL.md`, which forms level one of the three levels the guide calls progressive disclosure.